Testing an adaptive thinking change on Claude Platform means running one set of requests twice, once with the change and once without. Adaptive thinking lets Claude choose per request whether and how long to reason, and a change might be a new effort level or an added prompt line. Four results are compared before shipping: how often Claude thinks, output tokens, latency, and answer quality. The `thinking_tokens` value in each response's `usage`, followed across a sample of real traffic, shows what the change did.